**Complex problems get surface-level treatment from Claude Opus 4.8 in two of our services. One can be slower, the other runs at `low` effort and can't. Same fix for both?**

Different fixes. For the service that can tolerate more latency, raise the effort parameter to `high` or `xhigh`. On Claude Opus 4.8, that is the recommended response to shallow reasoning on complex problems, ahead of prompting around it. For the service that must stay at `low` for latency, keep the level and add targeted guidance to the prompt:

```text
This task involves multistep reasoning. Think carefully through the problem before responding.
```

Prompt text like this is the option for cases where effort has to stay at `low`. Wherever effort can go up, raise it first.